**Q: My prompt box in the Claude Code VS Code extension got replaced by `This session is still open somewhere else`. I assume that's a harmless glitch and I can click Open here anyway?**

Don't click it yet. The message means that another Claude Code process has that conversation open. Using one conversation in two places can mix up its messages, so confirm that the other process has ended before you click **Open here anyway**.

The other process could be `claude` running in a terminal, the same conversation in another VS Code window, or a process left from before the extension restarted. Close the first two yourself. The last kind usually ends within about 10 minutes.